Confirming that exercises suit a particular condition, modifying them after an assessment, and flagging movements to avoid are jobs for a doctor or physical therapist. For that reason, a routine should go to one of them before the first workout, most of all when it addresses pain management or injury recovery. This holds for routines researched by Claude, which draws on reputable sources but supplies material to discuss with healthcare providers rather than medical advice.